**The `TaskOutput` tool in Claude Code (deprecated)**

`TaskOutput` is a Claude Code tool that was deprecated in version 2.1.83, released March 25, 2026. The replacement named in that release was a different way of reaching a background task's output: using the `Read` tool on the path of the background task's output file instead of calling `TaskOutput`.